**Q: New to this, so bear with me. Say someone emails me with no signature at all, and the `crm-autopilot` skill from Anthropic's Small Business plugin adds them to HubSpot. Where would it get their name and company from?**

For names, the skill's instructions point to two places: an email signature or a calendar invite. It fills the HubSpot properties `firstname` and `lastname` from one of those if available, and it leaves them blank if the name is unknown. So with no signature and no invite showing the name, both fields stay empty. The `company` property has its own rule: `crm-autopilot` sets it from the email signature domain or from the calendar organization, if either is available.